# Troubleshooting: errored results in a Claude API Message Batch

**Symptom.** Some lines in the results file of a Message Batch have a `result` whose `type` is `"errored"`, which means that processing of those requests failed.

**Where the cause is recorded.** Such a result has an `error` field holding an `ErrorResponse`. Its own `type` is `"error"`, which says nothing about the cause. The useful details are in the `error` object nested inside it (an `ErrorObject` with `type` and `message`). Beside that object is `request_id`, which may be a string or null.

```json
{"custom_id": "row-12", "result": {"type": "errored", "error": {"type": "error", "error": {"type": "api_error", "message": "Internal server error"}, "request_id": null}}}
```

**Reading the category.** The inner `type` takes one of nine values: `invalid_request_error`, `authentication_error`, `billing_error`, `permission_error`, `not_found_error`, `rate_limit_error`, `timeout_error`, `api_error` or `overloaded_error`.

**A handler never sees gateway timeouts.** Check the string being compared. The object is named `GatewayTimeoutErrorObject`, but its `type` is `timeout_error`, with the default message "Request timeout". In the same way, the failure whose default message is "Internal server error" is an `APIErrorObject`, and its `type` is `api_error`.

**A handler that used to work has stopped matching.** Look for a comparison against `message`. That field is an explanation written for people, and its wording can change, so it should not be matched in code. Branch on the inner `type`, which names the broad category of the error, and keep `message` for display or logging.